**I thought Claude could search archived Outlook mail, but some of my older messages never turn up. What's going on?**

Outlook has two things called an archive, and Claude's Microsoft 365 connector covers only one. It searches every folder in your primary mailbox, including the Archive folder. It doesn't search the separate Online Archive mailbox, also called the In-Place Archive. If a retention policy moved your older messages there, they won't appear in Claude's results.

You have two ways to work with such a message. Move it back into a folder in your primary mailbox so that Claude can search it, or open it in Outlook and paste its content into your chat.